**Which `model` and `max_tokens` values does a batched moderation call to Claude use, compared with a one-comment call?**

Anthropic's Python examples use the same model for both, `claude-haiku-4-5-20251001`, picked because the Haiku model costs less. The token limit is what changes. Here `client` is the Anthropic Python SDK client and `assessment_prompt` holds all the messages and the unsafe categories:

```python
response = client.messages.create(
    model="claude-haiku-4-5-20251001",  # Haiku model for lower costs
    max_tokens=2048,  # increased to handle batches
    messages=[{"role": "user", "content": assessment_prompt}],
)
```

The call that moderates a single message against category definitions sets `max_tokens=200`, while the batch call raises it to 2048. A batch reply may list many violations, each with an ID, categories and an explanation. You might need a higher value still for longer responses, within the maximum output that your chosen model allows.